Information-only controls and automatic controls in claude.ai Security posture share a rule: an attestation on them, meaning a person's recorded statement about the control, ends when the control's current value (`current_value`) changes. `allowed_invite_domains` is an example of the first kind, which is reported but not rated, and `sso_enabled` of the second, which is checked automatically. A further rule covers only some automatic controls: an accepted risk (`accepted_risk`) on them ends once the check passes.